**Q: New admin here. I was asked to move a plugin's hook onto the remote server we use for Claude Desktop SSH sessions. What do I actually copy, and who should have access?**

Copy two things. The hook definition comes from the plugin's `hooks/hooks.json` file, and it will go into Claude Code's managed settings on the server. The scripts that the hook runs, along with any files that those scripts read, go into a folder on the server, such as `/opt/claude-hooks/scripts`.

Grant every user that the hook applies to permission to read that folder and run the scripts. Write access should belong to an administrator alone, and that covers the folder, its contents, and its parent folders. These permissions don't make the hook tamper-proof, because it still runs under each user's login.